**What do `old_start` and `new_lines` mean in this code execution result? Claude flipped a debug flag and I can't decode the output.**

You're looking at the result of `str_replace`, the edit command of the code execution tool's `text_editor_code_execution` sub-tool on the Claude API. It edits the file at `path` by swapping `old_str` for `new_str`. In the result, `old_start`, `old_lines`, `new_start`, and `new_lines` locate the change, and `lines` holds the diff, with `-` marking removed lines and `+` marking added ones. Replacing `"debug": true` with `"debug": false` on line 3 of `config.json` returns:

```json
{
  "type": "text_editor_code_execution_str_replace_result",
  "old_start": 3,
  "old_lines": 1,
  "new_start": 3,
  "new_lines": 1,
  "lines": ["-  \"debug\": true", "+  \"debug\": false"]
}
```